A game developer named Kofi tried to pay for Claude late one evening and got a decline he could not explain. His address was correct, his balance was healthy and his card was an ordinary credit card.

Sometimes the card is not at fault. Temporary technical issues or network disruptions can cause declines on payments to Anthropic, and these may resolve on their own.

Kofi has two options. If he has access to another payment method, he can use it to complete the purchase. It should be one that Anthropic accepts, which for all purchases means a credit or debit card, since PayPal, Venmo and similar third-party processors are not accepted. Otherwise he can attempt the same transaction again at a later time. A retry is not guaranteed to succeed, so if the decline repeats, he should ask his issuing bank for the reason.